**Can I copy our effort setting and output cap from Claude Opus 5 straight into Claude Opus 5.6 and call it done?**

Treat both values as open questions. Whatever model you start from, the Claude Opus 5.6 migration checklist for Messages API code asks you to test several effort levels and to revisit your output token limit.

Coming from Claude Opus 5, there are specific differences to account for. The default effort on Claude Opus 5.6 is lower than on Claude Opus 5, and you should set the effort level explicitly. You also can't disable thinking on Claude Opus 5.6, so handle thinking blocks in every response and budget for their tokens. Compare a few effort levels in a development environment before production traffic moves.